Amara, a mobile developer, rewrote her team's written instructions for its pull request agent and committed the edit on her feature branch. She opened a pull request and expected the agent to follow the new wording there, but its work still matched the old instructions.

The cause is where PR Steward looks. PR Steward is the agent that works on a team's open GitHub pull requests, each in a cloud session. In an Anthropic-hosted environment, it reads instruction files from the repository's default branch. Amara's edited copy exists only on her feature branch, so the version that PR Steward reads is still the old one.

To change what PR Steward follows, she needs to get the edited instruction file onto the default branch, for example by having the pull request that changes it reviewed and merged.